**"Additional usage credits are required"**

"Additional usage credits are required" appears in a Claude Code project when two things are true: a thread or the project conversation made a request that your plan covers only with usage credits, and usage credits aren't turned on. Asking for a model or a context size outside your plan is one example. After credits become available, retry by sending another message. Threads are the sessions Claude starts for tasks, and Projects are in public beta on Pro, Max, Ultra, Team, and Enterprise plans.